`tool_use_id` identifies the call that a Claude Managed Agents (beta) `user.tool_confirmation` event decides, and the event's `result` is `"allow"` or `"deny"`. The TypeScript reference custom tool loop fills this same field whether the call is a custom, built-in or MCP tool call:

```typescript
{
  type: "user.tool_confirmation",
  tool_use_id: call.id,
  result: approved ? "allow" : "deny"
}
```

Returning a custom tool's output works differently, because `user.custom_tool_result` names its call with `custom_tool_use_id`.